Priya runs a small documentation team. Each writer keeps a personal text file of instructions and pastes one into a chat with Claude whenever a document needs reformatting. The wording differs from person to person, and so do the results. Her team already has a Model Context Protocol (MCP) server for working with its documents.

The instructions belong on that server as MCP prompts. In MCP, a prompt defines a set of user and assistant messages that an MCP client can use. Priya can write one careful version of the reformatting instructions, define it on the server, and let every writer's client use the same messages.

Such a prompt should be of high quality and well tested. It should also be relevant to the overall purpose of the server that defines it, so a document server is the right home for a prompt that rewrites a document in Markdown format.